**Timeouts, shared functions and consistent returns in MCP servers**

Timeouts and connection errors need graceful handling in every network operation a TypeScript Model Context Protocol (MCP) server performs. Functionality the server has in common across its code should be pulled out into reusable functions, and similar operations should have consistent return types. A developer finds these three checks in the quality checklist of the Node/TypeScript MCP Server Implementation Guide, part of the mcp-builder skill in anthropics/skills. That guide is for SDK v1 (`@modelcontextprotocol/sdk`), and new servers follow the v2 guide.